**I want the words "this website" in my bot's Zoom chat message to be clickable without showing the raw URL. Can the Windows Meeting SDK do that?**

Yes. A link is attached to a range of the message text. The C++ chat example in the Zoom plugin, a partner-built entry in Anthropic's knowledge-work-plugins GitHub repository, creates an `InsertLinkAttrs` struct and puts the URL, as a wide string, in its `insertLinkUrl` field. It then calls `SetInsertLink(linkAttrs, start, end)` on the `IChatMsgInfoBuilder`, the message builder. The arguments 10 and 22 cover positions 10-21, which hold "this website".

```cpp
const wchar_t* content = L"Check out this website for more info";
builder->SetContent(content);

InsertLinkAttrs linkAttrs;
linkAttrs.insertLinkUrl = L"https://zoom.us";
builder->SetInsertLink(linkAttrs, 10, 22);
```